A bigger jump in output tokens, and accuracy that improves without catching `high`: that is the result at `low` or `medium` effort when Claude Sonnet 5.5, using adaptive thinking, is told to think before producing structured-output JSON for a multistep task. At `high` effort the same instruction works more efficiently, adding a modest number of tokens and nearly matching `xhigh`. The instruction in question is one sentence placed last in the system prompt:

```text
Think the problem through before you answer.
```